Developers should be able to tell an incubating Model Context Protocol extension from an official one. To prevent mix-ups, a package released from such work is required to have a name that signals it is experimental, and its repository is required to declare itself experimental and non-official, with the README as one suitable place. Both are MUST-level requirements on experimental extensions in SEP-2133, the MCP proposal created 2025-01-21 that has since reached Final status.